**Tool updates that close a waiting call on the primary thread**

Updating the agent's tools can close a call. In Claude Managed Agents (beta) with async tools, if you remove the tool of a primary-thread call that waits on you, the server closes that call. Its script receives the error and carries on, which can move the session to `running` with no event from you. The close isn't always immediate: it can wait until the thread next runs, such as after your next `user.message`. During that gap, a confirmation doesn't allow the call.